So that students encounter a task on its own terms, worksheets made under Anthropic's `k12-lesson-differentiation` skill drop supports without comment. A frame offered on Task 1 can simply be missing from Task 3, with nothing like "Try it without the frame" or "(No organizer this time)" to point out the gap. This ban on announcing scaffold removals is part of the skill's ELA (English language arts) rule R6, which is titled Invisible modifications.